Prompt caching on Claude Haiku 4.5 has three rates, each quoted per million tokens: $1.25 for a 5-minute cache write, $2 for a 1-hour cache write and $0.10 for a cache read. The read rate equals 10% of the model's $1 base input price. It should not be reused for other Claude models, because cache read prices differ by model. On Claude Opus 5.6 and Claude Sonnet 5.6, for instance, a read costs 5% of the base input price.